Richpanel, an AI-native helpdesk by its own description, lets its customers choose the model that their AI runs on. The three options are Claude, GPT and Gemini. The company also publishes how each model performs and what it costs. Richpanel states both points on its Claude marketplace listing under the heading "Open about models and cost."